An operations manager at an asset management firm watches her analysts spend most of the day on routine analytical and back-office tasks. She has heard that AI agents can take on such work, but general product overviews tell her little about finance, and she wants to see something aimed at her industry that she can watch when her schedule allows.

Anthropic's webinar "Claude for Financial Services: Putting agents to work" fits that need. It is available on demand and is described as a practitioner's session on Claude capabilities specifically for financial services. The session shows Claude taking on analyst- and operations-grade work, and it walks through how to deploy an agent against common workflows, wired into the data and tools a team already uses. She can watch it on claude.com among Anthropic's webinar resources.